Withdrawing an outsider's invitation to a Claude artifact takes away whatever access that invitation provided. Anthropic's Compliance API activity feed (`GET /v1/compliance/activities`) logs the withdrawal in the organization of the artifact's owner and names the member who did it as the actor. The access level that had been granted is in `role`. A missing `invitee_user_id` means nobody had accepted the invitation by the time it was withdrawn. These records have the type `claude_artifact_invite_revoked`.